**Getting quicker output in a Slack thread with Claude Tag**

A team that wants Claude to produce output more quickly in a Slack thread, and accepts paying more per token for it, is looking for fast mode. Organizations on the Team or Enterprise plan start with this capability switched off. Before enabling it for Claude Tag (Claude in Slack), note that the same setting governs Claude Code, so allowing fast mode for Slack threads also allows it in Claude Code.